**How a git command can run an arbitrary program without a Claude Code prompt**

Git options such as `--exec-path` and `-c` can run arbitrary commands. In `git -c core.fsmonitor=<script> diff main`, for instance, git executes the program that the command supplies. Claude Code lets that command through unprompted if your permissions include the allow rule `Bash(git * main)`. The cause is the rule's `*` wildcard: it stands before the rest of the command, accepts any text, and so covers whatever options get inserted at that spot.